# Questions and Answers: Where Claude Cowork Runs and How It Relates to Claude Code

**Is Claude Cowork an upgraded chatbot?**
No. It is a mode inside the Claude desktop app where Claude works on tasks alongside you, and it amounts to a different way of working with Claude.

**Why is it compared to Claude Code?**
The introductory video from Anthropic bills Cowork as "Claude Code for the rest of your work." The two are separate modes. Code mode, meaning Claude Code, is built for developers who write and ship software. It provides a full development environment that runs inside your codebase, with access to the terminal and git.

**How many modes does the desktop app have?**
There are three. Chat is for thinking with Claude, Cowork is for delegating to Claude, and Code is for building software with Claude. Knowledge workers will mostly live in Chat and Cowork, and they will turn to each for very different things.

**Can I use Cowork from my phone or the web?**
Yes, with conditions. Running Cowork in the cloud lets you start and check on tasks from the web and the Claude mobile app. This option is in beta and limited to eligible plans.

**What if a web tool I rely on has no connector?**
Cowork can reach it through your browser. Claude in Chrome reads the page and acts on it directly, which works for dashboards, portals or anything that sits behind a login.